**Where to look for each behavior in the road trip planner**

Anyone hunting for the planner prompt, or for the `multiagent` roster that refers to `agents/plan-reviewer.md` by its path, should open `agents/roadtrip-planner.md`. The `injection_location` of each vault credential is configured in `agents/setup.sh`. Client-side streaming, meaning the single EventSource, the SDK accumulator and the re-sync on every connect, lives in `src/lib/use-managed-agent-session.ts`. All three files belong to the road trip planner, the Claude Managed Agents quickstart in anthropics/claude-quickstarts.